**One of our services forgets to attach the user profile ID. The customer is approved and linked, so those Claude requests are covered anyway, I assume?**

Don't assume that. Linking in Anthropic's Verification Portal connects a user profile (your record for one end customer) to that customer's own Anthropic organization. Programs the organization is approved for then apply to requests carrying the user profile's ID, and you send that ID on every request you make for the customer. Fix the service that omits it.

Two more limits matter. Linking approves nothing by itself, so the approval has to belong to the customer's organization. Cyber Verification Program access levels are also an exception: the customer turns them on per linked user profile in the portal, and a level applies only where Anthropic allows it for your platform.